An IT administrator at a logistics company gets a message from the planning department: they want Claude connected to their issue tracker, and they ask whether anything has to be in place on the tracker's side first. The tracker is YouTrack, and the connection would come through the YouTrack plugin in the Claude marketplace.

There is a prerequisite. The listing states: "Requires automatic OAuth client registration in YouTrack." OAuth is a standard way for one application to be authorized to access another, and client registration is how the connecting application becomes known to the service.

The administrator's check is therefore whether automatic OAuth client registration is available in the company's YouTrack. The plugin that depends on it lets Claude find and summarize issues, create and update work, log time, and search or update knowledge base articles.